**The Observability Agent as an autonomous system**

The Observability Agent is a Python agent from a Claude Cookbook notebook published September 12, 2025, built with `claude_agent_sdk` and connected to GitHub through a Model Context Protocol (MCP) server. The notebook presents it as an autonomous observability system with three abilities: it monitors GitHub Actions workflows, it tells real failures apart from security restrictions, and it analyzes test failures in detail. The stated effect on a DevOps workflow is a shift from passive monitoring to intelligent incident response.